**Q: I'm about to connect HubSpot to Anthropic's Small Business plugin. How do I find out which parts of my CRM the `crm-autopilot` skill will touch?**

Read the skill's reference file, `hubspot-fields.md`. It is in the GitHub repository anthropics/knowledge-work-plugins at `small-business/skills/crm-autopilot/reference/hubspot-fields.md`. The file lists the specific HubSpot objects, properties and activity types that `crm-autopilot` reads from and writes to: contact fields, deal fields, and the email, call and note activities it logs. That list is also the boundary. Only the fields named in `hubspot-fields.md` are in scope for the skill, and everything else in your HubSpot account is left untouched.